**The agent is fixed, yet one conversation keeps failing**

A developer moves a Claude Managed Agents (beta) agent off a retired Claude model, confirms that fresh sessions work, and then sends a message to a session opened weeks earlier. That turn fails, as will every later one, because a session stays with the model it began on. The work has to go to a new session built from the updated agent. In the old session's events, the failure appears as `session.error` with the type `model_request_failed_error`.